**I'd guess the K-12 lesson plan skill attaches the lesson plan after the other files so that it shows up first in the chat. Is that the logic?**

Yes, that is the reasoning. The `k12-lesson-plan-creation` skill in anthropics/k12-teacher-skills tells Claude to present the Word documents to the teacher together and to attach the lesson plan last. According to the skill, chat surfaces stack attachments newest-first, so the final attachment lands on top. With `lesson_plan.docx` and `student_materials.docx`, for example, Claude would attach the student materials first and the lesson plan afterwards.